Claude Managed Agents cannot be used on Claude Models on Google Cloud (Google managed), which Google runs as part of Agent Platform. Three pieces of agent infrastructure are also absent: Agent Skills, the MCP connector, and programmatic tool calling. The list of unsupported API endpoints has five entries, namely the Message Batches API, Models API, Admin API, Compliance API, and Usage and Cost API. The Messages API and tool use are supported on this offering.